**Q: Claude Team/Enterprise: is chat history the only place the data lives?**

No. There are two things to distinguish on Claude Team and Enterprise plans. The first is the conversation history displayed in the product, where your prompts and chats are maintained so you can look back at them, and from which you can delete chats. The second is Anthropic's backend systems, where Anthropic retains data as well. Backend retention has its own terms, and the Anthropic Privacy Center describes them separately from its article on deleting Team and Enterprise data, so check there for how that data is handled. Deletion of data sent through the Anthropic API is likewise explained in an article of its own.